A weather-dashboard developer launched a command-line worker from his home directory and was surprised to see the agent's files land there. He also wants to point a test run at another key without changing his shell profile.

The command is `ant beta:worker poll`, the `ant` CLI's worker for self-hosted Managed Agents (beta) environments. Its `--workdir` flag names the directory that tools operate in and are sandboxed to. The default is `.`, which explains the stray files.

```sh
ant beta:worker poll --environment-id env_... --workdir /workspace
```

Omitted flags fall back to the `ANTHROPIC_ENVIRONMENT_ID` and `ANTHROPIC_ENVIRONMENT_KEY` environment variables. Passing `--environment-key` overrides the variable, which suits his test run. Further flags are `--unrestricted-paths`, `--max-idle` (default `60s`) and `--log-format`, and `ant beta:worker poll --help` describes them.